An engineer at a fintech startup wants to borrow some of Anthropic's advisor workflows as a starting point and needs to record the terms they come under and who holds the copyright. The Claude for Financial Advisors repository, anthropics/claude-for-financial-advisors on GitHub, is licensed under the Apache License, Version 2.0, and the README links to the text in the LICENSE file. Its copyright notice reads "Copyright 2026 Anthropic PBC." The project is described as a reference implementation, provided AS IS and without warranty. For the fork itself, CONTRIBUTING.md lists the design rules to keep when adapting the plugin.